Rafael is filling in the rules for when his team should undo a release of its search service, and he is stuck on two blanks. He doesn't know what error rate or response time counts as normal for the service today, so any number he picks would be a guess.

The blanks belong to the rollback triggers that the `/deploy-checklist` skill generates in Anthropic's Engineering plugin:

```markdown
- Error rate exceeds [X]%
- P50 latency exceeds [X]ms
```

When a monitoring connector is available (the skill calls it `~~monitoring`), Claude is told to pre-fill the rollback trigger thresholds from current baselines. It is also told to set up a post-deploy metric watch. Both steps apply only if monitoring is connected. Rafael connects his team's monitoring tool and runs `/deploy-checklist` again, so that the thresholds rest on current baselines.